A language-tutoring chat app shows Claude's reply as it is being written. Students don't complain about how long a full grammar explanation takes. They complain about the blank pause after pressing send. The developer has been logging only total response time, which doesn't isolate that pause.

The metric he needs is time to first token (TTFT). It measures the time from when the prompt is sent until the model generates the first token of the response. A token is the unit that language models count in place of words.

TTFT is particularly relevant when a Claude API application uses streaming, the feature that lets the model start sending its response before the full output is complete. Since the tutoring app streams to feel responsive, TTFT is the number to track for the opening wait that students notice.